**ripgrep in Claude Code**

ripgrep is one of the additional dependencies of Claude Code, the one tied to search. It is usually included with Claude Code, so most people who install Claude Code have no separate step to perform to get it. The word "usually" leaves room for setups where it isn't bundled. If search fails in a Claude Code session, Anthropic's search troubleshooting guidance for Claude Code is the place to turn.